**Q: What do the colors mean in a calendar from the catalyst-calendar skill, and what happens to events after they pass?**

The colors mark impact level. Under the catalyst-calendar skill in Anthropic's anthropics/financial-services repository, red means high impact, yellow means moderate and green means routine. Past events are meant to be kept. The skill says to archive past catalysts along with the actual outcome, and the reason it gives is that this "builds pattern recognition over time". An earnings report that has already happened, for instance, would be archived with a record of how it actually turned out instead of being dropped from the record.